**Q: What happens to provisioning in our Claude child orgs if we drop the final SSO or SCIM connection?**

Removing the parent organization's last connected SSO or last connected directory, whether by turning it off or by deleting its identity provider when another remains, switches child organizations that used directory sync to invite-only provisioning. In that mode, admins add users by invitation. If it was the last SSO, two more things change: Require SSO turns off on every domain of the parent organization, and organizations that used just-in-time (JIT) provisioning switch to invite-only too. This holds for the multiple identity providers beta, available to parent organizations enrolled in centralized management on Enterprise plans and Claude Platform.